**Q: I'm new to this. What happens if I ask for a differentiated English lesson but haven't shared any lesson at all?**

Anthropic's `k12-lesson-differentiation` skill calls this Scenario C in its English language arts (ELA) reference, and it tells Claude to ask you before proceeding. The question it supplies reads: "Happy to differentiate. Do you have a specific lesson in mind? You can paste it, share a file, or tell me the grade + strand (reading, writing, or both) + standard and I'll work from that." So you have three ways to answer. You can paste a lesson, share a file, or give the grade, the strand and the standard.